A trainer is preparing a short session for new hires in a legal department that has just connected Claude to its contract platform. He needs a few sample requests that show people how plainly they can phrase things.

The listing for the Chamelio connector on the Claude marketplace supplies three example prompts:

- "find our MSA with Acme and summarize the key terms"
- "which NDA requests are still waiting on legal review?"
- "start a new NDA request for Anthropic"

Together they show three things that Claude can do with Chamelio, a platform for in-house legal teams. The first searches the contract repository, with Acme as a sample company. The second checks on requests in progress. The third starts a new workflow run, which Claude does after confirming the values with the user.